# Error or Warning: Two Ways Protocol Concatenation Can Go Wrong

Step 5 of the clinical-trial-protocol skill, part of the anthropics/healthcare GitHub repository, joins three markdown files into one clinical trial protocol and then verifies the result. Its instructions give Claude a different message for a failure at each stage.

**When the join itself fails,** Claude is told to show an error:

```
Error: Unable to concatenate protocol sections.

Please check that all section files exist and are readable:
  - waypoints/02_protocol_foundation.md
  - waypoints/03_protocol_intervention.md
  - waypoints/04_protocol_operations.md

Error details: [error message]
```

**When the join succeeds but verification finds issues,** Claude is told to show a warning:

```
Warning: Protocol concatenation completed but verification found issues.

The file waypoints/protocol_complete.md was created but may be incomplete.
Please manually verify that all 12 sections are present.

Issues detected: [list issues]
```

| | Concatenation fails | Verification finds issues |
|---|---|---|
| Label | Error | Warning |
| Files named | The three inputs | `waypoints/protocol_complete.md` |
| User is asked to | Check that the inputs exist and are readable | Manually verify that all 12 sections are present |
| Detail supplied | The error message | A list of detected issues |

The two messages direct attention to opposite ends of the step. The error points back to the input files, while the warning points to an output that exists and may be incomplete.

Knowing what each input contains helps with the manual check. Step 5 preserves the files that it combines: the foundation file carries Sections 1-6, the intervention file carries Sections 7-8, and the operations file carries Sections 9-12. A part that seems to be absent from the combined document can be looked up in the file that covers its number.